**Effort sweep and prompt review after moving to Claude Fable 5.2**

An effort sweep tests a workload across effort levels, the setting that controls how deeply Claude Fable 5.2 thinks. After migrating from Claude Fable 5, run the sweep again on your own evals and establish new baselines for cost and latency. The migration also includes a review of what you carry over: system prompts, skills and other instructions that were designed for earlier models.